**Worked example: planning an ad experiment with UGC Video Ads Skills - Automations.app**

Suppose a marketer has one user-generated content (UGC) video ad and wants to compare versions that open with different hooks. The marketer turns to UGC Video Ads Skills - Automations.app, a Claude marketplace plugin on claude.com whose listing offers 17 practical skills for authentic UGC video ads. Three of those skills apply.

**Designing the versions.** The `ugc-creative-variants` skill designs controlled variations of a UGC ad. It can address hooks, creative angles, proof, the CTA (call to action), length or format, and the marketer here asks about hooks. The listing says the skill designs variations while preserving production feasibility and experimental clarity.

**Planning the on-screen text.** For the words that appear over the video, the marketer uses `ugc-caption-overlays`. This skill writes caption and text-overlay plans for UGC video ads. Those plans include readable subtitles, accessibility, disclosure visibility and synchronized proof.

**Deciding how to measure.** To judge the comparison, the marketer uses `ugc-attribution-testing`, which builds a measurement plan for UGC video ad experiments. The plan sets out clear metrics, attribution windows and conversion definitions, along with what the listing calls "honest causal limits."

**What remains.** At this point the marketer has variation designs, a caption plan and a measurement plan. The plugin is instruction-only, with no built-in publishing, recording or media generation, so recording the new hooks and publishing the versions are tasks it does not perform.